# Troubleshooting: surprises after moving off the Claude Enterprise reports

These symptoms appear when a Claude Enterprise integration moves from the legacy `usage_report`, `cost_report`, `user_usage_report` or `user_cost_report` endpoints to `/v1/organizations/analytics/usage` and `/v1/organizations/analytics/cost`, the beta Usage and Cost Analytics API.

**A model filter returns no rows and no error.** Check the spelling of each `models[]` value. The legacy reports rejected an unrecognized name with a 400 error. The newer API accepts it and matches nothing, so a typo can look like zero usage.

**Claude Tag spend vanished from a dashboard.** The product value in responses changed from `claude-tag` to `claude_tag`. Code that compares rows against the hyphenated string stops matching. The request side is tolerant, since `products[]` takes either spelling.

**A request with `exclude_deleted_users` fails with 400.** Add `group_by[]=actor`, which groups by the identity behind each request. The parameter is invalid without it.

**Non-user rows remain despite `exclude_deleted_users`.** That is expected. Only rows whose `actor` is a user with `deleted: true` get dropped. Rows for other kinds of identity and rows with `actor: null` are kept. Add `actor_types[]=user_actor` to see users only.

**Results are no longer daily.** The legacy bucketed reports defaulted `bucket_width` to `1d`. The parameter is now called `time_bucket_width`. It takes identical values but is optional and has no default, so send `time_bucket_width=1d` for daily rows.

**A bucketed query no longer fits the date rules.** On `usage_report` and `cost_report`, `ending_at` could be omitted alongside `bucket_width`, and per-minute (`1m`) buckets could cover as much as 31 days. Now `ending_at` must accompany `time_bucket_width`, and a `1m` request covers 24 hours at most. Split a longer per-minute range into several requests.